Marisol directs operations at a mid-sized biotech company, and her week disappears into browser tabs. Lab records live in one system, trial data in another, and the regulatory group keeps its own tools. Answering one question about a drug candidate means logging in to each and stitching the pieces together by hand.

Claude for Life Sciences is built for this. It adds specialized capabilities to Claude for life sciences researchers and organizations by connecting Claude to the data sources, tools and systems that teams use daily across R&D, clinical operations and regulatory affairs. With those connections in place, Marisol no longer has to toggle between platforms, and she can get insights that span the entire product lifecycle. The intended result is a faster timeline from discovery through approval, with the rigor and traceability that these workflows demand.